**Attributes shared by the two hook execution events**

`claude_code.hook_execution_start` and `claude_code.hook_execution_complete` are Claude Code OpenTelemetry events that both include these attributes:

* `hook_event`: the hook event type, such as `"PreToolUse"`
* `hook_name`: the full hook name including the matcher, such as `"PreToolUse:Write"`
* `num_hooks`: the number of matching hook commands
* `managed_only`: `"true"` when only managed-policy hooks are permitted
* `hook_source`: on these two events, either `"policySettings"` or `"merged"`